A ski resort's trip-planning kiosk is frozen each autumn: no code changes are allowed until the lifts close at the end of March 2027. The kiosk relies on Claude Opus 4.7, and the contractor who built it must confirm that the freeze is safe.

Three lifecycle facts answer him. Claude Opus 4.7 was released on April 16, 2026. Its status is "Active (legacy)", meaning it is an older model that is still available. Its retirement is set at "not sooner than April 16, 2027", one year after release.

A freeze ending in March 2027 falls inside that commitment. The contractor should read April 16, 2027 as the earliest possible retirement date and avoid promising availability beyond it. For later seasons he can check Anthropic's model deprecations page, which lists lifecycle status and retirement commitments for every Claude model.